**From Practice to Decisions in AI Fluency for Creative Work**

Claude Academy's AI Fluency for Creative Work course contains a lesson titled "Putting It All Together". It pairs a 12-minute video with an exercise named "Your Personal AI Use Policy", and it sets three learning goals. Learners who finish it should be able to trace the full analytical flow from articulated practice to documented decisions, to assemble a personal AI use policy that reflects their specific practice, and to stress-test that policy against realistic situations.

The analytical flow is the sequence that the course uses to reach decisions about AI in creative work. It runs in three stages:

1. The creator articulates their practice.
2. The creator analyzes their work using the course's lenses.
3. The creator applies what the course calls Delegation and Diligence.

This sequence does not end in one verdict. It lands at different outcomes for different pieces of work, so the same person can run it on two pieces and reach two different decisions. The video shows the flow from start to finish through a single case, following the work and workflows of one illustrator.

The varied outcomes match one of the lesson's key takeaways, which is that no single position on AI usage exists. AI usage is decided at the level of mode and task. A creative professional who asks whether AI belongs in their practice as a whole is therefore asking at a broader level than the one at which the course places the decision. The course directs the question to each mode of work and to each task.